**Bringing existing profiles of either type to Bedrock or Google-managed Google Cloud**

A team that plans to attribute end-customer requests on Claude Models on Google Cloud (Google managed) or on Amazon Bedrock may wonder whether only one kind of user profile is accepted there. Neither platform rules a kind out. The setting in question is the user profile's access type, and both of its options work on these two platforms: `passthrough` and `application`.